# Worked Example: One Report, Four Competencies

Suppose a marketing manager plans to write a quarterly report with help from Claude. The Claude Academy course "AI Fluency: Framework and foundations" organizes this kind of collaboration around four competencies. Here is how the course's learning outcomes line up with her project.

**Delegation.** She faces a decision about what part AI should play in the report. The course teaches learners to make such Delegation decisions strategically, using three elements: Problem Awareness, Platform Awareness, and Task Delegation.

**Description.** She needs to tell the AI what she wants. In the course, communicating clearly with AI happens through three kinds of Description, which are Product Description, Process Description, and Performance Description. Foundational prompting techniques are taught with them.

**Discernment.** A draft comes back, and she has to judge it. Learners practice critical evaluation of three things: the AI's outputs, its processes, and its behavior. When the draft falls short, she has a named method for improving it, the Description-Discernment loop, which the course teaches for refining results.

**Diligence.** The report will go out under her name. Taking responsibility for AI-assisted work is the subject of this competency, and the course breaks it into Creation Diligence, Transparency Diligence, and Deployment Diligence.

The four competencies are interconnected, and her project shows one of the links directly: refining the draft draws on Description and Discernment together.